**Q: After years at the bench, my list of things our methods can't do is longer than my list of ideas. Does the problem selection skill in Anthropic's Bio-Research plugin have a use for that?**

It does. Among the scientific-problem-selection skill's idea-generating prompts, called intuition pumps, #2 is "Identify Technology Limitations", which treats the fundamental limits of the technologies you use as opportunities. Each example pairs a limit with a direction. Microscopy cannot resolve beyond the diffraction limit, which points to super-resolution microscopy. DNA synthesis cannot make complete genomes, which suggests developing assembly methods. Genetic screens have precise input but imprecise output, so high-dimensional readouts are worth developing. Researchers knock out single genes although networks are complex, which calls for combinatorial perturbation methods.